**Q: I'm curious whether Anthropic's own people use Claude Duet. Any real examples of how it fits into their day?**

When it introduced Claude Duet, its app where Claude works as a proactive agent, Anthropic said staff had been using it to accomplish more and to leave more room for thinking and being present. Boris Cherny, who leads the Claude Code team, talks through his mental to-do list with Claude Duet on walks instead of saving that work for his desk. Chelsea Larsson, who leads the model and product behavior design team, hands Claude Duet her to-do list before leaving to be with her kids, and it saves the results for an evening report.